Zoom Agentic Search is an AI enterprise search product that is powered by Claude and listed on the Claude Marketplace. It provides grounded answers, meaning answers based on the user's own conversations and enterprise knowledge, and it delivers them directly within Claude. Its listing summarizes the product in one line: "Grounded answers from your conversations and enterprise knowledge, right within Claude."